**Reading the tags on a project through the Claude API**

A developer who wants to see which tags a project carries can fetch them with a single GET request among the Claude API's beta organization endpoints. The request path places the project's identifier where `{claude_project_id}` stands and ends in `/tags`:

```
GET /v1/organizations/apps/projects/{claude_project_id}/tags
```

Anthropic's API reference calls this retrieval operation Get Project Tags.